**Q: Two of my Claude for Manufacturing skills disagree slightly on a record's shape. The normal fix is a small converter between them, isn't it?**

No, the plugin's rules exclude that fix. The first rule of its handoff contracts, the files defining what one skill emits and another consumes, is "No transformation step in between." The producer emits exactly what the consumer reads. Where a translation layer appears, the contracts README treats it as a sign that one of the two skills has the wrong shape, and the fix belongs in that skill, not in a converter. The rule is stated specifically for the downtime record, which passes from `breakdown-diagnosis` to `daily-production-report`, and it holds for every contract in `shared/contracts/`.